SigV4 (AWS Signature Version 4) request signing with AWS IAM is the primary authentication method for Claude Platform on AWS. As the enterprise-native path, it integrates with the IAM policies, roles and auditing you already have. API key authentication is the second supported method, intended for simpler integration paths such as local development and scripts. The base URL and request format are identical under both.